To invite members to a Claude Console organization from code, or to take another sensitive action there, choose the credential with care. Since January 7, 2027, the default is that API keys are not permitted to do these things. The credential that Anthropic directs developers to for sensitive actions in a Claude Console organization is an access token.